**Is a Claude Tag API 503 on Bundle repositories the same failure as a 503 on Bundle plugins?**

They overlap only partly. On repositories, either GitHub failed or refused Claude's requests, or Anthropic couldn't complete a check. On plugins, Anthropic couldn't read the list or complete a check.

Repositories therefore have an extra place to look. If the `503` persists, confirm that no GitHub organization in the Bundle blocks Claude's GitHub App, for example with an IP allowlist.

For either list, read it again before retrying: part or all of a repositories change, or the plugins change, might already be stored. This applies to the Claude Tag API beta, which is open to Claude Enterprise organizations only.